**We call Claude through Microsoft Foundry. Are message threads limited to the direct Claude API, and what switches them on?**

Foundry is covered. Message threads, which keep a conversation on the server briefly so that later requests carry only new messages, are offered in beta on four platforms: the Claude API, Claude Platform on AWS, Claude Models on Google Cloud (Anthropic managed) and Microsoft Foundry. Turning them on takes two additions to a Messages API request: the `thread` parameter and the beta header `message-threads-2026-08-12`. In the Python SDK, the header goes in `betas`:

```python
client = anthropic.Anthropic()

first = client.beta.messages.create(
    model="claude-opus-5-6",
    max_tokens=1024,
    messages=[{"role": "user", "content": "Summarize our return policy options."}],
    thread={"type": "create"},
    betas=["message-threads-2026-08-12"],
)
```